Retrieve a Telemetry Destination can be called on the Claude API at `api.anthropic.com` with a single curl command. The destination's ID (`tdst_...`) goes in `$DESTINATION_ID`, the API key is sent as a bearer token in the `Authorization` header, and the optional `anthropic-version` header is set to `2026-10-21`. The call reads the destination's configuration, state, and most recent delivery results.

```bash
curl https://api.anthropic.com/v1/organizations/telemetry_destinations/$DESTINATION_ID \
    -H 'anthropic-version: 2026-10-21' \
    -H "Authorization: Bearer $ANTHROPIC_API_KEY"
```